**What few-shot image examples can and cannot promise**

Few-shot prompting with images gives Claude example pictures paired with their correct answers before the picture you want read. According to the Claude Cookbook vision notebook (published May 8, 2024; its code uses `claude-opus-5-5` through the Messages API), such examples can teach Claude how to read a visual input. In the notebook's run, two solved speedometer images were enough for Claude to read a third one properly. The same notebook adds a caveat: the technique doesn't always work, yet it is worth trying on your own use case.